Letting a few people keep Claude on their phones while everyone else is blocked can't be done by exempting them from an organization-wide block, because a custom role never loosens what the organization sets. On Enterprise plans the organization instead stays at No restriction. Everyone to be blocked joins a group that has a restricting custom role, and each of them is set to Custom on the Members page. A single restricting role blocks a person, since the Mobile app restriction applies whichever option is most restrictive.